At 9:00 the agent that compiles overnight bug reports for an e-reader app produced nothing, and the record of the attempt says `session_rate_limited_error`. The on-call developer refreshes the page for a few minutes, expecting a second try.

No second try is coming until the schedule fires again. In Claude Managed Agents (beta), a scheduled deployment starts sessions on a cron schedule and logs each attempt as a deployment run. When session creation itself is rate-limited, the failed run is written at once and not retried; the following attempt is the next scheduled occurrence. This error concerns starting the session only, since a session deals by itself with rate limits on its underlying API calls. If today's report can't wait, the developer can start a manual run from Python:

```python
run = client.beta.deployments.run(deployment.id)
```